**Scoring beyond pass or fail: Box and Deloitte**

A pass rate says whether a model finished a task acceptably. It does not show what the run cost, whether the result repeats or what kind of errors occurred. Box and Deloitte each measure more.

Box, an Intelligent Content Management platform, grades the deliverables that AI agents produce. Its test cases are built by experts and do not use actual customer content. For each task an expert writes a rubric, a set of weighted criteria, and includes traps that penalize a model for confidently stating something the documents don't support. During the same run Box records tokens, cost, time to finish and tools called. In Box's evaluations, Claude Opus 5.5 reached the same level of quality as Claude Opus 5 with a third of the tokens.

Box also measures consistency across repeated runs, since its customers tend to run one task across every contract or invoice. Yashodha Bhavnani, VP of AI Products at Box, said: "One run tells you what a model can do, repeated runs tell you what it will do. Inconsistency doesn't just cost you the bad deliverable; it costs you the ability to trust the good ones."

Deloitte's code review cases contain known defects, which lets it see which bugs a model catches, which it misses and how often it flags an issue that doesn't exist. Carl Bennett, CIO of Deloitte Consulting LLP, explained why these are counted together: "If you measure only bugs caught, you can reward a model for raising every possible concern. If you measure only false alarms, a model that says very little can look good while missing important defects." Deloitte found that Opus 5.5 caught more of the known bugs and left reviewers less noise.